**Background compaction algorithm, language-neutral?**

*No code. Just the order of operations on the Claude API.*

Background compaction (beta, header `compact-2026-09-04`, select models) summarizes older messages while the conversation carries on. It takes four steps:

1. Send the compaction request with the history as it stands, and note how many messages it held.
2. Keep appending new turns to the full history while it runs. Edit nothing already there, and start no second compaction request.
3. When the response has `stop_reason` `"compaction"`, remove exactly the messages you sent from the front and put the returned message in their place.
4. Use the swapped history on the very next request, so thinking produced in the meantime stays valid.

Any other `stop_reason` means no summary was produced, so the full history stays.